**Q: PowerShell tool in Claude Code: Windows only?**

No. Claude Code 2.1.111 (April 16, 2026) described it for all three platforms, with different handling.

On Windows, the PowerShell tool was rolling out progressively at that release, and the environment variable `CLAUDE_CODE_USE_POWERSHELL_TOOL` let you opt in or opt out.

On Linux and macOS, you could enable it by setting the same variable to `1`:

```
CLAUDE_CODE_USE_POWERSHELL_TOOL=1
```

Linux and macOS carry one prerequisite: the PowerShell executable `pwsh` has to be on your PATH.